**Attaching callbacks to agent events in the Python Agent SDK**

Once you have written a hook callback, it has to be tied to an event. Wrap the callback in a `HookMatcher`, put the matchers for one event in a list, and key each list by the event's name. One callback can appear under several events, as the logger does here:

```python
async def log_tool_use(input_data, tool_use_id, context):
    print(f"Tool used: {input_data.get('tool_name')}")
    return {}

options = ClaudeAgentOptions(
    hooks={
        "PreToolUse": [HookMatcher(hooks=[log_tool_use])],
        "PostToolUse": [HookMatcher(hooks=[log_tool_use])],
    }
)
```

Calling `query(prompt=..., options=options)` then runs with those callbacks in place. That event-to-matchers dict is the `hooks` option of `ClaudeAgentOptions` in the Python Agent SDK.